`name`, `issuer_url` and `jwks` make up this example Anthropic federation issuer, which registers a SPIRE trust domain for Workload Identity Federation with the Claude API:

```json
{
  "name": "spire-prod",
  "issuer_url": "https://oidc-discovery.prod.example.com",
  "jwks": { "type": "discovery" }
}
```

The `issuer_url` value is the public URL of SPIRE's OIDC Discovery Provider. Since `jwks` selects `discovery`, Anthropic requests `/.well-known/openid-configuration` from that URL, reads the `jwks_uri` in the response, and follows it to the trust domain's signing keys.